**When every MCP tunnel host needs its own renewal step**

Where certificate renewal happens in a Claude Enterprise MCP tunnel on multiple Docker Compose hosts depends on who issues the certificate. If setup is the issuer, the earliest host renews about every 60 days and the rest receive copies of the result. Renewal on each host is the procedure for the other case, where you are the issuer and the tunnel runs with your own server certificate.